**Import cookies from other browsers** is the setting that allows or blocks cookie import for Claude's built-in browser on Team and Enterprise plans. It sits under **Built-in browser** in **Organization settings > Capabilities**, and it appears only while **Built-in browser** is on. A change to it can take up to an hour to reach a Claude desktop app that is already running.